**Q: How does a user present their screen in a Zoom Video SDK for Web session?**

The presenting user's app calls `startShareScreen()` on the media stream and passes it a canvas. Calling `stopShareScreen()`, which takes no argument, ends the share. Both are async calls made with `await`.

```javascript
// Start sharing
await stream.startShareScreen(canvas);

// Stop sharing
await stream.stopShareScreen();
```

The media stream, `stream`, is obtained with `client.getMediaStream()` after `client.join()` completes. These two methods cover the sending side. Receiving a share is event-driven and uses different methods: a handler for the client's `active-share-change` event calls `stream.startShareView(canvas, payload.userId)` or `stream.stopShareView()`.